The customer-inquiry-intake skill of Anthropic's Claude for Manufacturing plugin tells Claude never to infer a tolerance, whether from the feature type, from what is typical or from the other dimensions on the print. A `specs` entry with no source reference is rejected by the contract, and the downstream `quote-build` skill blocks on it. The skill explains that an unsourced tolerance is an inference, and inferences get priced and then contractually committed to.